**Copying from remote Claude Code without OSC 52**

To get text out of a Claude Code session running over SSH when your terminal ignores the OSC 52 clipboard sequence, let the terminal do the selecting. Drag while holding `Option` in iTerm2 or `Fn` in Terminal.app, then press your terminal's normal copy shortcut, for example `Cmd+C`. If you want terminal-handled selection for the entire session, set the variable `CLAUDE_CODE_DISABLE_MOUSE=1` on the remote machine, not the local one.